While wiring Zoom into an event-ticketing web app, Samuel figures Zoom will need his app's random secret eventually. He considers adding it to the login link up front to save a step.

He should not. The Zoom plugin's PKCE guide, in Anthropic's knowledge-work-plugins repository, lists this as a common mistake. In PKCE (Proof Key for Code Exchange), the `code_verifier` stays secret so that someone who intercepts the authorization code cannot exchange it. It must never go in the authorization URL:

```javascript
// WRONG
authURL.searchParams.set('code_verifier', verifier);
```

Of the PKCE values, the authorization request sends only the `code_challenge`, which is the verifier's SHA256 hash, and the method:

```javascript
// CORRECT
authURL.searchParams.set('code_challenge', challenge);
authURL.searchParams.set('code_challenge_method', 'S256');
```

The verifier is sent only later, in the token exchange at `https://zoom.us/oauth/token`.